Building a legal platform for a population of 280 million during a hackathon was the subject of an afternoon talk on the Builder stage at Code w/ Claude 2026 Tokyo. The speaker was Ilham Firdausi Putra, listed on the agenda with Pasal.id, and the session carried the title "How I built a legal platform for 280 million people at the Claude Code Hackathon".